`anthropic.DiagnosticsParam{}`, left empty, sends nothing in the Claude Go SDK. That matters for cache diagnostics, a prompt caching feature of the Claude API that is used by sending the `Diagnostics` field on every turn. The first turn therefore cannot rely on the empty struct and must set `PreviousMessageID` to an explicit null, built with `param.Null[string]()` from the SDK's `param` package.

```go
import "github.com/anthropics/anthropic-sdk-go/v2/packages/param"

// first turn
Diagnostics: anthropic.DiagnosticsParam{PreviousMessageID: param.Null[string]()},
```